Tying a Claude API message to the end customer behind it takes two steps in Python. First the customer is registered as a user profile, here one that buys API access from you:

```python
profile = client.user_profiles.create(
    name="Example Corp",
    access_type="passthrough",
    external_user_details={"reference_id": "cust-123"},
)
```

Next, a request to `claude-opus-5-6` carries the returned ID:

```python
message = client.messages.create(
    model="claude-opus-5-6",
    max_tokens=16000,
    messages=[{"role": "user", "content": "Hello"}],
    user_profile_id=profile.id,
)
```

Attribution comes from the `user_profile_id` argument, and a request with no profile isn't attributed to any customer.